**When to leave `--defer-shutdown-max-min` unset**

`--defer-shutdown-max-min` delays the drain, or graceful shutdown, of a Claude Code self-hosted runner, and it depends on a long enough stop timeout on the host. If that timeout expires before the runner finishes, the sessions still on the runner miss their `post-session` lifecycle hook. An operator who cannot cover the full sum of the deferred minutes, the post-release grace and the drain should leave the flag unset, so the runner drains on the first signal. The flag requires Claude Code v2.1.238 or later; self-hosted environments are in public beta on Team and Enterprise plans.